**Comparison: sec-default in ordinary sessions and in Cowork cloud sessions**

Claude Code's built-in `sec-default` mod keeps an organization's controls out of reach of a person's plugins from a seat in the prepend tier, the organization's tier above those plugins. The managed setting `prependPlugins` lists that tier. The rules differ in a Cowork cloud session that asks its organization for its managed settings.

| Question | Other sessions | Cowork cloud session asking for managed settings |
| --- | --- | --- |
| What seats the mod? | Managed settings or a managed-mcp.json on the machine, a Team or Enterprise plan, or the HIPAA mod | It is seated by default |
| Can a `prependPlugins` list leave it out? | Yes; the organization's list decides at every reload | An omission does not unseat it |

In other sessions, a seat from managed settings, the plan or the HIPAA mod lasts for the rest of the session, and a plan that reads differently at a reload, through a newly appeared `apiKeyHelper` or another sign-in, leaves it standing.

The Cowork exception follows from where the list lives. Any `prependPlugins` list such a session can hold comes from a file in its container, and the session can write that file just as its environment can. A list like that may add a hold and never lift one.

The Cowork default ends only when all four conditions hold:

1. Anthropic's settings route has answered that nothing is set.
2. The server has named a Free, Pro or Max plan for the launch's login.
3. That login's organization is the one the host launched the session for.
4. The host's plan variable agrees or is absent.

At that point nothing is known to seat the mod, as in the terminal. A policy served later restores it.